**Inputs and outputs: the two kinds of files in the Claude Files API**

Files held by the Files API differ by origin, and origin decides the direction in which they can travel. An input is a file that you upload. An output is a file produced during Claude's work.

Inputs move toward the model. The Files API is available on every model, and the way an input is supplied depends on the product. A Messages API request names the upload's `file_id` in a `document`, `image` or `container_upload` block. Managed Agents offers two routes: the file can be mounted in the session's sandbox as a session resource, where it appears read-only under `/mnt/session/uploads`, or its `file_id` can go in an `image` or `document` block of a `user.message` event.

An input does not come back out. Its metadata shows `"downloadable": false`, and a download attempt returns a 400 error, so an application that needs the original bytes again should keep its own copy. Files created by skills or by the code execution tool are the downloadable kind. In a Managed Agents session, files that the agent writes to `/mnt/session/outputs/` can be retrieved with the Files API.

Billing follows use of content, not movement of files. There is no charge for uploading an input, downloading an output, listing files, fetching metadata or deleting a file. When a Messages request uses a file, its content is priced as input tokens. Consider a dataset uploaded once and a chart downloaded afterward: neither Files API operation is billed.